**How do I test the daily-brief agent without it posting to Slack?**

Do a dry run by changing one access level. In the daily-brief quickstart (anthropics/claude-quickstarts), a Claude Managed Agents scheduled deployment that normally posts a short brief to a Slack channel, open `agents/daily-brief/deployment.md` and find the state memory store under `resources`. It ships with `access: read_write`. Set it to `read_only`:

```yaml
resources:
  - path: ./memory_store_state.yaml
    access: read_only
    instructions: Your state. Bookmarks, ledger, notes, proposals, and run records.
```

With the state store read-only, the agent posts nothing and prints the brief instead. The preferences store is not involved in this switch, since it is already `read_only`.